**The application logs are empty, but something is turning Claude away**

A site reliability engineer runs an MCP server behind her company's edge protection. The hostname resolves publicly, `curl` from home gets an answer, and nothing redirects. Claude still fails to connect to it as a connector.

Her next suspect is the WAF, the web application firewall that filters traffic before it reaches the application. claude.ai connectors send requests from Anthropic's infrastructure, so a successful test from her home says little about how the edge treats Claude's traffic.

To rule out a block, she checks the server's edge logs for `403` or `429` responses. If they show Claude's requests being refused, she can allowlist Anthropic's published egress IP range, the set of addresses that Anthropic's outbound requests come from. Anthropic lists these ranges in its IP address reference.